**I've run design orgs for years, and my read is that Figma pitches Make as something that erodes the lines between designers, engineers and PMs. Is that accurate?**

Yes, that matches how Anthropic's case study on Figma describes it. According to the case study, Figma Make, which uses Claude to turn prompts or existing designs into working prototypes and apps, is blurring the boundaries between different roles. It says the shift goes deeper than tools and is changing how teams approach product development. The case study names three crossovers: engineers can design, product managers can prototype, and designers can ship software. It also says Figma Make helps everyone visualize an idea, take part in the design process, and bring a product to life.